**A session that stays blocked, or a blocked prompt that gets through**

After an Amazon Bedrock guardrail blocks a prompt sent through the Claude apps gateway, a developer may find that subsequent prompts keep getting blocked until the offending one is removed. That happens with `user_messages`, `all_messages`, and `all_messages_and_system` tagging. The opposite pattern, where the following Claude Code prompt succeeds and the blocked text reaches Claude within the conversation, belongs to `last_message`. These are values of `input_tagging` in the `guardrail` block, available from Claude Code v2.1.316 on the gateway server.